**Code review: session summaries in a Python `SessionStore`**

This Claude Agent SDK adapter mirrors transcripts to a backend and implements the optional `list_session_summaries`, which lets session listing read metadata for all sessions in one call instead of falling back to `list_sessions` plus a `load` per session. Keeping the summaries current inside `append` is the right placement. The submitted code, where `self.db` is the author's own client, has four problems.

```python
async def append(self, key: SessionKey, entries: list[SessionStoreEntry]) -> None:
    await self.db.add_entries(key, entries)
    old = await self.db.get_summary(key["session_id"])
    summary = {
        "session_id": key["session_id"],
        "mtime": 0,
        "data": {"count": len(entries), "previous": old},
    }
    await self.db.put_summary(summary)
```

1. **`data` is built by hand.** In a `SessionSummaryEntry`, `data` is opaque state owned by the SDK. Produce the entry by calling the exported `fold_session_summary` helper (`foldSessionSummary` in TypeScript) on each batch, then persist `data` verbatim without interpreting it.

2. **Subagent batches reach the summary.** Skip the summary step when the key has a `subpath`. Subagent transcripts must not contribute to the main session's summary.

3. **`mtime` is a placeholder.** The field holds the storage write time of the summary sidecar, and it must use the same clock source as the `mtime` values that `list_sessions` returns. The fold never sets it, so in Python overwrite the field on the returned entry at persist time. TypeScript adapters pass it through the `options.mtime` argument.

4. **The read and the write are unguarded.** Two concurrent `append` calls for one session can race on the sidecar. The fold itself is pure, so the protection belongs around the whole read-fold-write sequence: use a transaction, a compare-and-swap, or a per-session lock.